**Q: We already have a VPC and IAM identities in our account. I believe the riv2025-long-horizon-coding-agent-demo CDK stack can reuse them. Am I right?**

You are right. The stack in Anthropic's archived re:Invent 2025 demo accepts context variables, passed with `--context key=value`, for existing resources:

- `vpcId` uses an existing VPC. By default the stack creates a new one.
- `agentCoreRoleName` names an existing IAM role for AgentCore and has no default.
- `githubActionsUserName` names an existing IAM user for GitHub Actions and has no default.
- `agentRuntimeId` gives the AgentCore runtime ID for log group config. Its default is the placeholder `YOUR_AGENT_RUNTIME_ID`.

The repository's CLAUDE.md warns that `agentCoreRoleName` must match the container's execution role, `claude-code-agentcore-role`, or the container silently crashes.